**I copied a server from our `.mcp.json` into Claude Code's `managedMcpServers`, with `${RECORDS_KEY}` in a header so each dev's env var fills it in. It never loads. Why?**

The `${RECORDS_KEY}` reference disqualifies it. Claude Code doesn't expand environment variables in `managedMcpServers`, the managed setting (v2.1.259 or later) for providing remote MCP servers to every user, so an entry with a `${VAR}` reference in any value is dropped. Write literal values only.

Check the copied entry for four members that are also forbidden: `command`, `args`, `env`, and `headersHelper`. Any one of them fails validation, and `/status` shows the notice.

For per-user access, leave out `headers` and let each developer sign in with OAuth. A literal header value is readable by anyone who can read the managed settings.